**Custom roles in Claude Enterprise: what the Admin API exposes**

A Claude Enterprise (claude.ai) organization can have custom roles, each of which grants a set of permissions. These roles come from two places: they are defined in claude.ai organization settings, or Anthropic provisions them. The Admin API treats them as a read-only catalog. Endpoints under `/v1/organizations/rbac_roles` report which roles exist and what each one grants, but they do not change roles. The catalog returned belongs to the calling organization, and Claude Console organizations have no access to these endpoints.

Three reads make up the catalog: listing roles, fetching one role, and listing a role's permissions. Each accepts the `read:members` scope, and an organization-level key is sufficient.

Listing uses `GET /v1/organizations/rbac_roles`. With the Python SDK:

```python
client = anthropic.Anthropic()

roles = client.beta.organization.rbac_roles.list(limit=20)

for role in roles:
    print(f"{role.id}: {role.display_name}")
```

The response holds a `data` array plus the paging fields `has_more` and `next_page`:

```json
{
  "data": [
    {
      "type": "rbac_role",
      "id": "rbac_role_01CdEfGhIjKlMnOpQrStUv",
      "display_name": "Engineering base",
      "created_at": "2026-03-18T10:01:42Z",
      "updated_at": "2026-05-02T08:55:09Z"
    }
  ],
  "has_more": false,
  "next_page": null
}
```

Two fields identify a role, and they serve different purposes. `display_name` carries the role's name. For roles that Anthropic provisioned, this name may not match the label shown in claude.ai, and Anthropic might change it. The `id`, here `rbac_role_01CdEfGhIjKlMnOpQrStUv`, is the value to store whenever a system needs to refer to the same role later.